**Where do vaults and memory stores live in the `ant` command tree? I can't work out what to type.**

They live under the `beta:` prefix. The Anthropic CLI groups these beta resources there: agents, sessions, environments, deployments, vaults and memory stores. The prefix goes in front of the resource name, and the action and flags follow. Fetching one agent by its ID looks like this:

```sh
ant beta:agents retrieve --agent-id agent_01...
```

For commands under `beta:`, `ant` sends the right `anthropic-beta` header automatically, so you add nothing for it unless you want to override it with `--beta <header>`. Run `ant --help` to see the exact resource names for vaults and memory stores, then append `--help` to a subcommand for its flags.